**Q: Anthropic TypeScript SDK repo: how do I run just a few ecosystem test projects, and without rebuilding each time?**

With no arguments, `pnpm test:ecosystem` builds the SDK, packs it into a tarball and runs every ecosystem test project, each of which is a small project that installs that tarball. Pass names or globs to narrow the run. The `--list` flag prints the projects along with their known failures. To avoid building and packing again, combine `--skip-build` and `--skip-pack`, which reuses the existing `.pack/anthropic-ai-sdk.tgz`.

```sh
pnpm test:ecosystem                          # build, pack and run every project
pnpm test:ecosystem node-ts-esm 'browser-*'  # run projects by name or glob
pnpm test:ecosystem --list                   # list projects and known failures
pnpm test:ecosystem --skip-build --skip-pack # reuse .pack/anthropic-ai-sdk.tgz
```